**`is_error: true`: marking a failed call for Claude**

`is_error: true` is set on a `tool_result` block, the block an application sends to the Claude API to report a tool call's outcome. It tells Claude that the call failed. Typical triggers are a malformed date or an event that a calendar API rejects. In a hand-written agent loop, the code should catch the error and return its message with this flag instead of crashing. A Python example:

```python
{
    "type": "tool_result",
    "tool_use_id": block.id,
    "content": str(exc),
    "is_error": True,
}
```